**Getting the first look at every event in Claude Code**

An administrator may want the company's own mod (a code-running plugin) to inspect an event before anything a user installed touches it, and then to see the outcome once those user mods are done. That placement allows rewriting the event, rejecting it, or bypassing users' mods altogether. Listing the mod's id under `prependPlugins` in Claude Code managed settings provides it. One check applies from Claude Code v2.1.323 onward: confirm that the hooks still catch the controls and drawings of other mods. Receiving another mod's `$.ui.focus` calls, for example, takes a broader matcher on the `ui.focus` hook.